**Collecting a deliverable from Claude Managed Agents**

Many agent jobs end in a file, for example a report produced under a `user.define_outcome` rubric. Runtime code needs to know where that output goes and how to enumerate it. In Claude Managed Agents, whatever artifacts a session produces end up in `/mnt/session/outputs/`. To see them from the application, take the session object for that run and hand its ID to the listing call:

```text
files.list({scope_id: session.id, ...})
```